**The life of an output file, stage by stage**

This timeline follows one file, `summary.md`, from its creation inside a Claude Managed Agents (beta) cloud session to its arrival in a TypeScript application.

**Stage 1: before the session.** The agent's configuration has to allow file creation. Either the `write` tool or the `bash` tool must be enabled for the agent to produce output files.

**Stage 2: during the turn.** The agent saves `/mnt/session/outputs/summary.md`. The Files API captures files in that directory without any upload call from the developer.

**Stage 3: the turn ends.** The session emits `session.status_idle`. For about 1 to 3 seconds afterwards the file may still be missing from `files.list` because indexing lags. An application that sees an empty result here should retry once or twice.

**Stage 4: listing and download.** The application asks for the files scoped to the session and fetches each output:

```ts
for await (const f of client.beta.files.list({
  scope_id: session.id,
  betas: ["managed-agents-2026-04-01"],
})) {
  if (!f.downloadable) continue;
  console.log(f.filename, f.size_bytes);
  const resp = await client.beta.files.download(f.id);
  const text = await resp.text();
}
```

If the session was created with an input file mounted as a resource, that input shows up in the same list as `summary.md`. The test on `downloadable` passes over mounted inputs, so `client.beta.files.download(f.id)` runs only for what the agent wrote. The loop logs each output's `filename` and `size_bytes`, and `resp.text()` yields its contents as a string.